Priya, a mobile developer, has Claude Code running a long build in the foreground and wants it out of her way without stopping it. Her terminal setup intercepts Ctrl+B before Claude Code receives it, so she assumed she had to wait for the build to finish.

The action she needs is `task:background`, which backgrounds the current task. It belongs to the `Task` keybinding context. A context is the part of the app where a set of shortcuts applies, and `Task` is active while a task is running in the foreground.

Claude Code gives `task:background` two defaults: Ctrl+B, and the chord Ctrl+X Ctrl+B, which means pressing Ctrl+X followed by Ctrl+B. Priya can try the chord. If she prefers a different key, she can run `/keybindings` to open `~/.claude/keybindings.json` and bind `task:background` in a block whose context is `Task`.